A freelance web developer named Tobias has installed the Telegram plugin for Claude Code, the messaging bridge listed in the Claude plugin marketplace. A colleague is joining him on a restaurant booking site, and Tobias wants to know where to review who is allowed to use the bridge.

One command answers this:

```
/telegram:access
```

The Telegram plugin has access control built in, and its listing names three things that are managed through `/telegram:access`: pairing, allowlists and policy. An allowlist is a list of those who are permitted, so it is the item closest to Tobias's question about his colleague. Pairing and policy are handled through the same command, which means that he has a single name to remember for all three. Whenever he needs to manage any of them for his Telegram channel, he uses `/telegram:access`.